**Q: I have to maintain a service still on the November 2025 computer tool for Claude. Remind me what its request and responses look like?**

That is `computer_20251124`, sent with the beta `computer-use-2025-11-24`. Its `tools` entry has the name `computer` and states the display size (these numbers are examples):

```json
{
  "type": "computer_20251124",
  "name": "computer",
  "display_width_px": 1024,
  "display_height_px": 768
}
```

When Claude calls the tool, the action it wants arrives in `input.action`.

This form keeps working on the models and platforms that offer it, which is not all of them: Claude Opus 5.6 and Claude Sonnet 5.6, for example, return a 400. The current form is the computer toolset, `computer_toolset_20260801`, and the two can't share a request.